Help-desk writers at a software company keep answering the same questions, and a support engineer wants to publish, edit and retire their answers in Zoom Virtual Agent from his own tooling. Those answers are knowledge management articles. The partner-built Zoom plugin for Claude, in anthropics/knowledge-work-plugins, has a granular OAuth scopes reference in its oauth skill that matches each article endpoint to a scope string:

```
Get articles     zva:read:list_km_articles
Get article      zva:read:km_article
Create article   zva:write:km_article
Update article   zva:update:km_article
Delete article   zva:delete:km_article
```

Each one is also listed with an `:admin` suffix, such as `zva:update:km_article:admin`. The two read endpoints have nearly identical names but different scopes: the plural "Get articles" uses `list_km_articles`, and the singular "Get article" uses `km_article`.